**If the QuickBooks profit and loss summary says expenses are zero, that means nothing was recorded, correct?**

Not necessarily. Anthropic's cash-flow-snapshot skill, which ships in the Small Business plugin and forecasts cash over 30, 60 and 90 days, warns that the QuickBooks P&L (profit and loss) summary can report expenses as zero even when real expense rows exist. A zero in that summary field therefore doesn't prove the books hold no expenses. The skill has Claude read `shared/quickbooks-report-traps.md` before quoting any total from a QuickBooks summary object. To get the expense figure, it says to add up the rows or use the detail call.